An identity provider may reject `offline_access` on the client that Claude Desktop on 3P uses for Vertex Workforce Identity sign-in. That scope is part of the default space-separated list in `scopes`, which is `openid profile email offline_access`. Only in this situation should an administrator enable the boolean `omitOfflineAccess` in `inferenceVertexWorkforceOidc`, because every token expiry then forces users through a new sign-in.